**Required, Degrades and Optional**

Required, Degrades and Optional are the only three missing behaviors permitted in a Claude for Manufacturing handoff contract, where every field declares what the consuming skill does when that field is absent. With Required, the consumer blocks and says which field is missing and which skill should supply it. With Degrades, it proceeds and states the limit in its output, in words. Optional marks a genuinely additive field whose absence needs no comment. "Guess" and "default silently" are not permitted, and per `absent-is-not-zero.md` an absent field is never read as a zero, an empty list or a clean result.